**Is `read:compliance_org_data` sufficient to get the person behind an attestation?**

*It reads Security posture, so I expected the attester's identity to come along with it.*

By itself it isn't. `read:compliance_org_data` lets a Claude Enterprise Admin API key read Security posture through the Compliance API, but reading who made a Security posture attestation takes one of two scope setups:

- `read:org_audit`, or
- `read:compliance_user_data` and `read:compliance_org_data` on the same key

Since your key already has the second of that pair, the missing piece is `read:compliance_user_data`. Even with the right scopes, the key reads this only where the endpoint returns it for the organization. Compliance API scopes also work only while the Compliance API is on.